Each morning Declan reads paragraphs of agent output in a cron log to work out whether last night's code review ran and whether it found trouble. His monitoring cannot interpret any of it.

An unattended review on the Claude Agent SDK reports to a program, so its output should be exit codes and fixed lines that a scheduler can grep. The Python script `scheduled_review.py`, from the Claude Cookbook's scheduled repository reviewer, uses three signals. A verdict line, `VERDICT: ok` or `VERDICT: concerns`, answers for the repository, and a failed run never prints one. A completion line, `REVIEW-RUN-COMPLETE: cold` or `REVIEW-RUN-COMPLETE: resumed`, prints only after a successful run. A non-zero exit marks every failure.

A `concerns` verdict still exits 0, so Declan alerts on the line itself, anchoring the grep at the start of the line:

```
grep '^VERDICT: concerns' /srv/reviewer/review.log
```